`ANTHROPIC_API_KEY` is the environment variable that the Anthropic Ruby SDK takes its Claude API key from by default, which makes these two lines equivalent:

```ruby
anthropic = Anthropic::Client.new(api_key: ENV["ANTHROPIC_API_KEY"])
anthropic = Anthropic::Client.new
```

If the key is a personal or service account key scoped to the organization, requests must also carry the workspace ID in the `anthropic-workspace-id` header. Workload Identity Federation is among the other authentication options.